A podcast network generates show notes with Claude from two places: a Functions app that handles new uploads and a Kubernetes cluster on Azure that works through the back catalog. The developer wonders whether one way of proving identity covers both.

Workload Identity Federation (WIF) for the Claude API has two Azure paths. The Functions app uses a managed identity, as do VMs, VM Scale Sets, App Service and Container Apps. The cluster, on Azure Kubernetes Service (AKS), uses Entra Workload Identity.

What Anthropic sees has the same shape either way. The Microsoft Entra ID token presented for exchange carries the tenant-specific Entra issuer, and it holds the managed identity's object ID in both the `sub` and `oid` claims. The paths differ only in how each workload obtains that token before exchanging it at `POST /v1/oauth/token`.